Service accounts from any Google Cloud project, including projects that belong to someone else, can obtain a federated Anthropic token when a Claude API federation rule matches Google subjects by wildcard. In Workload Identity Federation, the rule is the resource that accepts or rejects a workload's identity token. The leading digits of a Google service account's numeric ID form no stable prefix, so matching on them admits arbitrary accounts. The setting that causes this exposure is a `subject_prefix` ending in `*`.